Campfire builds an AI-native ERP (enterprise resource planning system) for finance teams and uses Claude Tag in Slack. Anthropic's Claude Tag guide for startups, published November 13, 2026, recounts how a Campfire engineer tagged Claude on a report that some finished answers from the company's AI agent weren't reaching users. Claude had a pull request open 21 minutes later, and it was merged that afternoon.